**Q: Is a tool result's `content` from the Python tool runner always a list of blocks? My display code assumes so.**

That assumption fails on errors. With the Anthropic Python SDK's beta tool runner, as used in the Claude Cookbook zoom-tool notebook, an errored tool call carries a plain string as its `content` instead of a list of blocks. Only successful zooms have images to show, so the notebook checks the type first:

```python
peek = cast(Any, runner.generate_tool_call_response())
for tool_result in peek["content"] if peek else []:
    if isinstance(tool_result["content"], list):
        show_tool_result(tool_result["content"], show_text=False)
```

Here `peek` is the tool_result message that the runner sends next, and `show_tool_result` is the notebook's own helper for displaying the images among a result's content blocks. String content fails the `isinstance` check and is skipped.